# Decision guide: authenticating Claude Code plugin archive downloads

A plugin in a Claude Code marketplace can use an `archive` source, which means Claude Code downloads the plugin as a file such as a zip. When that file sits in a private registry, you authenticate the download by choosing the HTTP headers Claude Code sends with it. Two decisions follow.

## Is the value long-lived or short-lived?

Use `headers` to set the values directly. Choose a `headersHelper` command instead when the value expires quickly, for instance a token the registry generates on request. Claude Code runs the command and treats the JSON object it prints as the headers for that place. `headersHelper` needs Claude Code v2.1.238 or later.

## Which downloads need the headers?

**Choose the marketplace's `url` source** when the archives share an origin with the catalog. This is the source the marketplace was registered from, such as an `extraKnownMarketplaces` entry in settings. Its headers accompany archive downloads whose scheme, host, and port all match the marketplace URL. A helper set here runs ahead of every fetch of `marketplace.json` and ahead of every archive download on that origin, and the output of a single run is reused for up to 60 seconds.

**Choose the plugin's entry** when one plugin needs its own credentials. The field goes beside `source` in that plugin's `marketplace.json` entry, which is possible on v2.1.238 or later. Only that entry's download carries the headers. A helper set here runs in one situation: a user installs or updates that single plugin by itself.

As an example, a catalog at `https://plugins.example.com/marketplace.json` may list an archive on `registry.example.com`. The hosts differ, so headers on the `url` source don't reach that download, and the plugin entry is the place to set them.